**200 MB, 1000 plugins, 30 minutes**

Three numbers matter when planning how to distribute plugins across a Claude Team or Enterprise organization. A ZIP file larger than 200 MB can't be uploaded, a check that runs on both the client and the server. The cap of 1000 plugins is counted per marketplace and is identical whether plugins arrive by manual upload or by GitHub or GitLab sync. Any single sync operation times out after 30 minutes. These values are the limits for organization plugin marketplaces.